**A colleague sent me the link to Organization settings > Tunnels in claude.ai, and it opens a different settings page. Broken link?**

Check your access first. A link that lands on another settings page has the same fix as a **Tunnels** page missing from **Organization settings**. Confirm that you're an Owner (Owner or Primary Owner) in an organization on the Enterprise plan, and that no compliance configuration rules out tunnels. When both hold and the page still doesn't appear, ask your Anthropic account team for access to MCP tunnels.

A related state can look like a bug too. If the **Tunnels** page opens but allows only archiving and revoking, that is expected when your organization has lost the use of tunnels.